The diagnostic report in Claude Desktop on third-party (3P) is the file to prepare before requesting support for a failed installation or setup. It is a `.zip` file, generated on the affected machine from **Help → Troubleshooting → Generate Diagnostic Report**. Review the files inside the `.zip` file first, and then send it to your Anthropic representative.